"The path to an AI-native SDLC: where and how to start," an Anthropic article dated December 17, 2026, sorts a team's code into three risk tiers, ordered from lower to higher risk. Exploration covers work such as prototypes and throwaway scripts, and people review the output. Routine covers work such as small, well-tested changes, and people review test results and findings. Critical covers areas such as payments and authentication, and people review every step from spec to release. SDLC stands for software development lifecycle.